A designer who manages her Mac's software with Homebrew wants to try Claude Code. She has not touched Homebrew in months, and her install attempt ends with `Cask 'claude-code' is unavailable: No Cask with this name exists`. A cask is Homebrew's name for this kind of package. For Claude Code, that message is fixed by updating Homebrew, after which she can try the install again.

Some weeks later she copies an upgrade command from a coworker and gets a different error: `Cask 'claude-code@latest' is not installed`. The two messages name two casks, `claude-code` and `claude-code@latest`. The fix for the second message is to upgrade the cask that was actually installed. She installed `claude-code`, so that is the name her upgrade has to use.